Ravi upgrades his Python backend, downloads an eligibility list without any extra setup, and assumes that recording a user's policy attestation will need no setup either. He also needs a way to take an attestation back later.

The two operations differ in the beta user profiles resource of the Anthropic Python SDK. As of version 2.18.0 (2026-12-07), that resource no longer sent a beta value by default. Reading or writing `policy_attestations` required the caller to pass the beta value `platform-efs-attestation-2026-11-05`. The eligibility list methods (list, retrieve and download) sent that beta value themselves, which explains why his download needed nothing added.

Each value in `policy_attestations` was an object, or null to withdraw it. Ravi passes the beta value on every call that reads or writes the field, and writes null for an attestation he wants to withdraw.